Three questions explain a Security posture event read from the Compliance API Activity Feed: which recommended setting or practice it concerns, what happened to the statement a person recorded about it, and what value that statement holds. The setting or practice is called a security control, and the recorded statement is called an attestation. The answers sit in the `control` field (for example `directory_sync_enabled`), the `action` field and the `status` field, in that order.